**Runbook: a coding session stops syncing with Git**

Use this entry when an agent on a self-hosted Claude Managed Agents server could reach its repository earlier in a session and now can't fetch or push.

**Git requests now return `403`.** Check whether the session reached `git.max_session_transfer_bytes` (`CMA_GIT__MAX_SESSION_TRANSFER_BYTES`). One server adds up a session's uploads and downloads, and at the default of `8589934592` bytes (8 GiB) it refuses the next Git requests. The count goes back to zero whenever a sandbox picks up the session. Raise the value, or set `0` to remove the limit. Any other value must be at least `1048576`.

**One large push fails.** Compare its size with `git.max_push_bytes` (`CMA_GIT__MAX_PUSH_BYTES`), which defaults to `2147483648` (2 GiB) and can't go below `1048576`.

**Many sessions use Git at the same moment.** Each server carries at most `git.max_concurrent_transfers` (`CMA_GIT__MAX_CONCURRENT_TRANSFERS`) Git requests at once: `32` by default, `1` at minimum.

**A push to a new ref is refused.** Look at `git.allowed_push_refs` (`CMA_GIT__ALLOWED_PUSH_REFS`). The entry `refs/heads/agent` allows only the branch of that name, while `refs/heads/agent/` allows every branch below it. With the setting absent, nothing can be pushed. Branch deletions and changes to tags or other non-branch refs are always refused.

**Finding what the agent already pushed.** Its commits carry the author `Claude` with the address `noreply@anthropic.com`, unless `git.commit_author_name` and `git.commit_author_email` were changed. Those two are set together.

After you edit the settings file on Docker Compose, restart the server and confirm that the second command shows `healthy`, because the restart succeeds even when the server can't start:

```bash
docker compose restart cma-server
docker compose ps cma-server
```